**Advice that can't be tested still costs tokens**

Some prompt lines are too vague for any result to prove them wrong. They consume tokens all the same, and they weaken the important instructions around them. When a Claude-powered app's prompt is revised again and again in pursuit of a better eval score, lines of this sort build up unless each round includes a step that clears them out. In a hill-climbing loop, that recurring step is the de-fluff pass.